**Getting a `BetaToolRunner` (Anthropic TypeScript SDK)**

Creating a `BetaToolRunner` takes the usual message parameters, such as `model`, `max_tokens` and `messages`, with one exclusion: `compaction` can't be set, because every request in the loop would compact again. The same object holds `tools`, typed `Array<BetaToolUnion | BetaRunnableTool>`, plus the optional `max_iterations?: number` and `thread?: false`. The beta method that takes these parameters is `toolRunner()`. Here `calculatorTool` is a previously defined tool.

```ts
const runner = anthropic.beta.messages.toolRunner({
  model: 'claude-sonnet-5-6',
  max_tokens: 1000,
  messages: [{ role: 'user', content: 'Multiply 12 by 9.' }],
  tools: [calculatorTool],
  max_iterations: 5,
  thread: false,
});
```